**Management wants a name: who typed the prompt that got flagged?** Where in the Safety Case data do I find that?

In your own logs. The Safety Cases API (beta) gives a flagged message's recorded sender in `actor`, but that doesn't establish who wrote the prompt. On Claude Platform, the most person-like type is `user_actor`, with a `user_id` and `email_address`, and it identifies the account only. Someone other than the account's owner could be the author.

Take the message's ID from the read, for example `msg_01XFDUDYJgAACzvnptvVoYEL` in `details.message_id`, and look it up in the message IDs that your application logged. That lookup works only if you log message IDs, so add that logging if you don't have it.